An IT lead at a design agency once gave the studio's Slack workspace its own Claude instructions, and now wants that workspace to stop holding its own text. His draft script simply drops `instructions` from the request, and nothing changes.

That result follows from how the beta Update Slack Workspace endpoint of the Claude API treats Claude Tag settings. The call, `POST /v1/organizations/claude_tag/slack_workspaces/{id}`, is a partial update. Leaving a setting out means it is unchanged. Sending a setting as null clears it, and the workspace then inherits that setting. His body should therefore be:

```json
{
  "settings": {
    "instructions": null
  }
}
```

Because `model`, `enabled` and the other settings are absent from this body, the workspace keeps whatever it stored for them.